Compiling yesterday's orders into a report each weekday morning is the job of the sample Managed Agents (beta) deployment that illustrates the Claude API's `GET /v1/deployments` response. The instruction "Compile yesterday's orders into report.md." is stored as text content in a `user.message` event inside the `initial_events` field. The sample deployment is named "Daily order report".

```json
{
  "name": "Daily order report",
  "description": "Compiles yesterday's orders into a report every weekday morning.",
  "initial_events": [
    {
      "type": "user.message",
      "content": [{"type": "text", "text": "Compile yesterday's orders into report.md."}]
    }
  ]
}
```